All model calls of an industrial control-systems testing suite go to a Microsoft Foundry deployment hosted on Anthropic. When a customer asks to connect their approved Anthropic organization, the developer reuses the Foundry client to request the portal link, and the route isn't there.

The link in question is an enrollment link, which sends an end customer to Anthropic's Verification Portal to link their user profile, the record that identifies their traffic. The endpoint that creates it, `POST /v1/user_profiles/{id}/action_urls`, is not available on Microsoft Foundry. With a Foundry deployment hosted on Anthropic, the link is created from the Claude API organization that created the user profile. The developer therefore sends this request from that organization, with the profile's ID in the path and `action.type` set to `enroll_end_user` in the body.